**Is there a way to hook Claude up to Upwork?**

Yes. The Claude marketplace on claude.com lists an Upwork plugin, and its job is to connect Claude directly to Upwork. The listing carries the tagline "Post jobs, hire talent, or find work," which covers both people who hire on Upwork and people who look for work there. The page has an "Add to Claude" link for adding the plugin. Its listing names a set of tools for Claude, each starting with `upwork__`, including `upwork__find_jobs` and `upwork__find_freelancers`.